**Q: So once I switch on my own key, Anthropic goes back and re-encrypts all our old chats and files with it. How long does that migration take?**

There is no such migration. A customer-managed encryption key (CMEK) covers only the data written after the key takes effect. Anything that already exists at that point, including prior chats, files, and sessions, remains under Anthropic's key and is not re-encrypted.

For example, a file stored last month is still encrypted under Anthropic's key after your key takes effect today. The dividing line is the moment the key takes effect, which on Claude Platform can be up to a day after you attach it to a workspace already in use.